**Q: I use QuickBooks through Claude and heard the integration is changing. What's going on?**

On December 7, 2026, the Claude changelog announced a new Intuit QuickBooks plugin for Claude, in an entry titled "Bringing QuickBooks Financial Platform into Claude." The plugin replaces the older Intuit QuickBooks connector, which is retiring. Anyone who wants to keep using QuickBooks in Claude does so by switching to the plugin, because the older connector stops working in January 2027. The changelog describes the plugin as a way to catch up on your books inside Claude.